**Q: Am I right that the goal of an intercompany rec is for what related entities owe each other to cancel out once we consolidate? I'd like to know how Anthropic's finance plugin lays out the work.**

Yes. The plugin's reconciliation skill says balances between related entities are reconciled to ensure they net to zero on consolidation. Begin by pulling the intercompany receivable and payable balances for each entity pair. Compare Entity A's receivable from Entity B with Entity B's payable to Entity A, then identify and resolve the differences. After that, confirm that every intercompany transaction has been recorded on both sides. The final check is to verify that the elimination entries are correct for consolidation.